The `/build-dashboard` skill in Anthropic's Data Analyst plugin (`data`) follows a standard layout that Claude adapts to the content. At the top sit 2-4 KPI cards for headline numbers. The middle holds 1-3 charts for trends and breakdowns, with the primary chart taking the largest area. An optional detail table, sortable and scrollable, goes at the bottom for drill-down data. Filters are placed in the header or a sidebar, depending on complexity.